**Q: Counterparties expect tracked changes in a Word file. How do I get Claude's edits into that format without retyping them?**

Use Claude for Word, which works in the document you have open. In tracked changes mode, each edit it makes is a revision that you can accept or reject in Word's native review pane. A practical sequence for an NDA is to have Claude review the draft against your playbook first and check its findings. Once you agree with them, open the counterparty's draft in Word and ask Claude for Word to make the edits there. Go through the revisions in the review pane, and you have a redline to send back.